A hackathon team has one day to show a Zoom meeting running inside their study-group app. They want the shortest list of pieces that still counts as a real embedded meeting.

According to the Meeting SDK runbook in the Zoom plugin of Anthropic's knowledge-work-plugins repository, a Zoom Meeting SDK MVP (minimum viable product) requires two parts. One is a signature endpoint, a server route that generates the signature with the SDK Secret so that the secret never appears in browser code. The other is a frontend join through either `ZoomMtg` or `ZoomMtgEmbedded`.

`ZoomMtg` is the CDN global of Web Client View, and `ZoomMtgEmbedded` is the npm option of Web Component View. The team picks one, since the runbook says not to mix their APIs. A build that only produces `join_url` links is on the REST path and does not meet this requirement.